`claude plugin eval .`, run from the root of a Claude Code plugin, executes every case under `evals/`. As each run finishes, a progress line prints with that run's score and each grader's verdict. If Claude Code doesn't trust the directory yet, the command first asks `Trust this plugin directory?`, and `y` accepts. `claude plugin eval init` asks the same question under the same condition.

```bash
claude plugin eval .
```